**Q: What did Claude Code 2.1.208 do for performance? Numbers, please.**

Its changelog gives three sets of figures.

- **CPU:** per-tool-call CPU overhead dropped in print/SDK sessions with many MCP tools, because tool-pool assembly is now cached. The changelog reports up to 7x faster tool rounds at high tool counts.
- **Memory:** the file edit read cache is bounded to 16 MB instead of pinning up to 1,000 full files.
- **Disk:** session transcript size shrank by up to 79x in edit-heavy sessions, and checkpoint disk usage is bounded by pruning superseded file-history backups.

The 7x and 79x figures are "up to" values, and each is tied to its condition: high tool counts for the first, edit-heavy sessions for the second.